**I'm testing Events with the MCP Inspector web UI and I've got a tunnel running. How do I tell the Inspector which public URL servers should deliver webhooks to?**

Pass the web-only flag `--webhook-public-address <url>`. It sets the public base URL at which MCP servers reach the Inspector's Events webhook receiver, and that URL is usually a tunnel you run yourself.

```bash
mcp-inspector --webhook-public-address https://tunnel.example.com
```

The Inspector appends `/webhooks/events` to the value unless it already ends in that path, so you can supply either the base address or the full one. The `MCP_WEBHOOK_PUBLIC_ADDRESS` environment variable carries the same setting, and when both are present the flag wins. The CLI and TUI clients don't define this flag.